**Programmatic Tool Calling and the cost of raw tool results**

Programmatic Tool Calling (PTC) on the Claude API lets Claude write code that calls tools inside the Code Execution environment and removes irrelevant data before it reaches the model's context window. The Claude Cookbook tutorial published November 24, 2025 showed the cost this addresses. In its traditional tool-calling run with claude-sonnet-4-6, input stood at 2,473 tokens on the request that produced eight `get_expenses` calls. Once the eight raw results were sent back, the next request's input was 51,744 tokens.